SharedArrayBuffer, abbreviated SAB, is a web API that enables shared memory in JavaScript. It significantly improves performance for WebAssembly-based features, and Zoom uses it to power advanced features. This description comes from a Meeting SDK Web reference inside the partner-built Zoom plugin for Claude, which lives in Anthropic's knowledge-work-plugins GitHub repository at `partner-built/zoom-plugin/skills/meeting-sdk/web/concepts/sharedarraybuffer.md`.